Has anything changed in the beta that an application relies on? The question comes up because a Claude API beta, such as `context-management-2025-06-27` for context editing, is experimental: it can receive breaking changes with notice, and it can be deprecated or removed. A developer who sends beta names in the `anthropic-beta` header and wants news of updates to those features should read the Claude Platform release notes.